Carlos is the Owner of his agency's Team plan. He has prepared cloud environments for everyone to share, yet members keep starting sessions in personal setups, and results differ from person to person.

Claude Code 2.1.347 added a setting to Claude Code on the web for this. It is an Owner setting on Team and Enterprise plans, and it turns off personal cloud environments. Once they are off, members can start new sessions only in environments that are shared with the organization.

Carlos meets both conditions, since he holds the Owner role and his plan is Team. He checks that the shared environments cover what his designers and developers need, then uses the setting, so that each new session begins in one of the organization's shared environments.